**Aren't Agent Skills model-independent?**

*It's the same `SKILL.md` text whichever Claude model reads it, so one round of testing should cover everything, right?*

The text is identical, but the results may not be. Skills act as additions to models, so a Skill's effectiveness depends on the underlying model. Instructions that work perfectly for Claude Opus might need more detail for Claude Haiku. A single round of testing therefore tells you about one model only.

Test the Skill with all the models you plan to use it with. If the same Skill will serve several of them, for example Claude Haiku, Claude Sonnet and Claude Opus, aim for instructions that work well with all of them rather than tuning the wording for just one.